**Q: Which tools does doc-coauthoring use on the artifact, and do brainstorm lists go in there too?**

Brainstorming lists stay out of it. Anthropic's doc-coauthoring skill (anthropics/skills repository) says never to use artifacts for them, since brainstorming is just conversation. The artifact, where available, holds the document being written. The skill's artifact management rules tell Claude to use `create_file` for drafting full sections and `str_replace` for all edits, and to provide the artifact link after every change. So the numbered options Claude brainstorms for a section appear in the chat, while each revision of the draft goes through `str_replace` and is followed by the link.